Raúl leads a small team whose continuous integration runs outside GitHub Actions. He wants the GitHub App on the repository, but he has avoided the setup because he expected it to add a workflow and ask for a secret he has no use for.

Claude Code's `/install-github-app` command supports this narrower install. Version 2.1.187 (June 23, 2026) made the GitHub Actions workflow setup optional, so a user can install just the GitHub App and skip the workflow and secret steps.

In a Claude Code session on 2.1.187 or later, Raúl runs:

```text
/install-github-app
```

He completes the GitHub App installation and skips the steps for the workflow and the secret. A team that does use GitHub Actions can still go through those steps in the same command.